A hospital kitchen's planning tool asks Claude to arrange a month of menus around dozens of supply and staffing constraints. On the hardest months, the response contains no menu at all, because Claude spent its whole output allowance working the problem out. The developer's retry loop resends the request from scratch.

The Claude API has a feature for this case, Resumable Messages. Thinking, Claude's reasoning before the answer, shares the `max_tokens` limit with the answer text. When thinking uses all of `max_tokens`, Resumable Messages lets Claude continue that same reasoning in another request.

The developer spots the case by a `stop_reason` of `max_tokens` on a response where thinking took the full limit, then continues through Resumable Messages in place of the blind retry. Raising `max_tokens` also helps on requests that need the reasoning.